Workload authorization grants (beta, per-agent OAuth access tokens) are set up by the operator of a self-hosted Claude Managed Agents server, once for each MCP server, in five steps:

1. Have the owners of the authorization server and the MCP server set up their servers to accept grants.
2. Check that the steps fit your server.
3. Allow the hosts and list the authorization server in the settings file.
4. Check all host entries.
5. Restart your servers.